**Does Claude forget everything when I start a new chat? I always assumed each conversation begins from zero.**

That assumption doesn't hold when Claude's memory is turned on. Memory is context that persists from one chat to the next. While it is on, Claude takes notes on what you tell it and brings those notes into later chats, so something you explained about your research in one conversation can be available in another. The condition matters: this carry-over through memory happens only if memory is enabled. Claude is also the one that decides what is worth keeping, so the notes may not include everything you said. You can read and edit them in the memory section of Settings.